Making the `gh` token used by Claude Code cloud sessions stop working entirely requires revoking it on GitHub. Expect two side effects: the GitHub CLI gets signed out on your machines, and cloud sessions can't reach GitHub until you repeat `gh auth login` and `/web-setup`. For someone who signed in to `gh` through the browser, the thing to revoke is found on GitHub under **Settings > Applications > Authorized OAuth Apps**, in the entry named **GitHub CLI**.